**My chart assumes the first item is the oldest day and that quiet days show up as empty entries, like Claude Enterprise `usage_report`. Safe on `/analytics/usage`?**

Neither assumption holds. The legacy `usage_report` and `cost_report` return time buckets oldest first, empty ones included. The Usage and Cost Analytics API (beta) returns rows ranked by `order_by`, and only for combinations that have data. Each row states its own `starting_at` and `ending_at`, keeps its dimensions in `group`, and keeps its metrics in `usage` or `cost`. Add `order_by=time&order=asc` to get chronological order.

The fields themselves are familiar: metric and amount fields, the user `actor` fields and `data_refreshed_at` all carry over.